**How can my Lambda function call the Claude API using its IAM role?**

*My function already has AWS credentials through its role. Can that identity get me into the Claude API, and what happens when the token runs out?*

Use Workload Identity Federation, in which the workload exchanges an AWS-signed OIDC identity token for Claude API access. Call the AWS STS operation `GetWebIdentityToken` and set the audience to `https://api.anthropic.com`. Hand the result to the federation credentials of the Anthropic SDK through its identity token option, which is `identity_token_provider` in Python.

For expiry, check whether your SDK's option takes a token provider. Where it does, the SDK goes back to STS for a new token on every refresh. The same STS approach works on EC2, ECS and EKS, because it relies on the workload's ambient AWS credentials.